# Decision guide: recording a feature's tolerance in a geometry estimate

In the claude-for-manufacturing plugin (GitHub repository anthropics/claude-plugins-official), the geometry estimate contract gives every feature row a required `reading_basis` that says where its tolerance came from. The four values match those of the intake form.

| Situation | `reading_basis` | Consequence |
|---|---|---|
| The drawing prints a callout | `printed_callout` | The tolerance is entered as read |
| A general note covers the feature | `general_note` | This counts as reading, and the row cites the note |
| Path A: text specifications, no drawing | `from_text` | All rows on the path use this value |
| Path C1: row read from a STEP file | `unreadable_flagged` | No tolerance exists to read, so `tolerance` is null and the row goes on `unreadables` |

Beyond such reading, the contract holds that "anything else is not a tolerance at all."

**May `tolerance` be null?** Only where the drawing gives none and no general note applies, and the feature then appears on `unreadables`.

**Is `tolerance_driver` true?** Set this required boolean to true where the tolerance, not the geometry, decides the process. A reamed bore, a KC (key characteristic) and a flatness callout are the contract's examples.

**Which list receives the item?** Three lists are required:

- `tolerances` collects every tolerance read, each with `characteristic`, `value`, `reading_basis`, `source_ref` and `key_characteristic`, which is the drawing's KC label or null.
- `unreadables` records what could not be read, where, and why it matters. An empty list declares that everything was read.
- `questions_for_estimator`, which may also be empty, holds inferred datums, assumptions in the operation list and anything else the estimator must rule on at Gate 3, the approval step that precedes hours.